**An alternative to raw requests and manual Console work**

Someone who manages an Anthropic organization and wants to avoid both composing raw requests and making changes by hand in the Claude Console has two other options as of Aug 26, 2026. One is the ant CLI. The other is an Anthropic SDK, available for Go, Java, C#, PHP, Ruby, TypeScript, and Python. Both give access to the Admin API, released there as a beta, and the SDKs place it under this path:

```
client.beta.organization
```